**Q: I'm new to message threads. My continue request carrying an async tool result got `thread_not_found`. What now, and will a fresh thread even accept a result like that?**

Replay, and yes, it will. Message threads are a Messages API beta (header `message-threads-2026-08-12` on every request of the thread). After that 404, take your own saved copy of the conversation and send all of it in a new create request: full `messages`, `system` and `tools`, plus `"thread": {"type": "create"}`. Include the result that failed to go through. A create request takes any result that a request without `thread` would take, so the result isn't rejected for being part of a new thread. Later turns continue from the new response's `id`.